Raw footage has filled the laptop of Olu, a video editor who uses Claude Code for batch renaming scripts. His next message fails with:

```text
Could not refresh your login: the disk that holds the Claude Code config directory (~/.claude by default), or your disk quota on it, is full · Delete files you no longer need on that disk, then try again · Signing in again won't help
```

His instinct is to run `/login`. That wouldn't help while the disk is full, because Claude Code couldn't save a new login.

Olu needs to free space on the disk that holds the Claude Code config directory, which is `~/.claude` in his home directory unless `CLAUDE_CONFIG_DIR` is set. Then he sends his message again. Had the error come from a script, he would rerun its `claude -p` command after clearing space.